**Our backend is in a language we haven't set up an Anthropic SDK for. Does that rule out Claude Managed Agents?**

No. Claude Managed Agents works over raw HTTP, and that is the intended route when you work without an SDK or need the requests themselves. You send JSON to `https://api.anthropic.com` with cURL or any HTTP client. Managed Agents is in beta, so the requests include the `managed-agents-2026-04-01` beta header. This call creates an environment:

```bash
curl -X POST https://api.anthropic.com/v1/environments \
  -H "Content-Type: application/json" \
  -H "x-api-key: $ANTHROPIC_API_KEY" \
  -H "anthropic-version: 2026-10-21" \
  -H "anthropic-beta: managed-agents-2026-04-01" \
  -d '{
    "name": "my-dev-env",
    "config": {
      "type": "cloud",
      "networking": { "type": "limited", "allow_package_managers": true, "allow_mcp_servers": true }
    }
  }'
```

Agents are created the same way with `POST /v1/agents`, and sessions with `POST /v1/sessions`.